`requires_action` asks a Claude Managed Agents client to reply and keep listening. When it is the `stop_reason.type` of `session.status_idle`, the client sends what the agent is waiting for, either a `user.tool_confirmation` or a `user.custom_tool_result`, and stays in the stream loop. Self-hosted sandboxes add an exception. There the client must first confirm that a call is actually pending, because this idle with nothing to answer means that the worker failed the work item it claimed.